A breakout room (BO) error numbered 0 to 3 in the Zoom Windows Meeting SDK points to one of four conditions. A null BO controller, with the SDK not initialized, gives 0, named `BOControllerError_NULL_POINTER`. An incorrect current status gives 1, `BOControllerError_WRONG_CURRENT_STATUS`. If the token is not ready, the number is 2 and the name is `BOControllerError_TOKEN_NOT_READY`. Lacking the privilege for an action produces 3, which is `BOControllerError_NO_PRIVILEGE`.